**`span.end()` in a `finally` block around Anthropic Java SDK calls**

`span.end()` closes an application's own OpenTelemetry span, and in Anthropic Java SDK tracing it belongs in a `finally` block after the SDK call. The span is first created with `tracer.spanBuilder("summarize_issues").startSpan()`. A try-with-resources statement on `span.makeCurrent()` keeps it current while the SDK call runs, for example while a session event is sent.

```java
Span span = tracer.spanBuilder("summarize_issues").startSpan();
try (Scope scope = span.makeCurrent()) {
    // ... send the session event ...
} finally {
    span.end();
}
```